Valuation, charts and report assembly all draw on one Excel workbook. For valuation (Task 3) it supplies discounted cash flow (DCF) inputs and projected financials; for charts (Task 4), the data behind revenue trends, margin charts and scenario comparisons; and for report assembly (Task 5), the financial data used in report tables and analysis. That workbook is the financial model produced by Task 2 (Financial Modeling) of the initiating-coverage skill in Anthropic's anthropics/financial-services repository.